A session budget in Claude Managed Agents is a hard spending cap on one session. It is denominated in dollars and enforced by the platform itself, and its amount is written in cents, so "500" means $5. The feature is separate from `task_budget` on the Messages API, despite the similar name. `task_budget` counts tokens rather than money, is advisory rather than enforced, and gives the model a figure to pace itself against within a single agentic loop.

```python
session = client.beta.sessions.create(
    agent=AGENT_ID,
    environment_id=ENVIRONMENT_ID,
    budget={
        "type": "limit",
        "max_list_cost": {"amount": "500", "currency": "USD"},  # $5
    },
)
```